`data_refreshed_at` is the RFC 3339 timestamp of the export that served a response from the legacy Claude Enterprise endpoint `GET /v1/organizations/analytics/user_usage_report` (scope `read:analytics`). Data beyond this watermark is incomplete, so for stable results set `ending_at` to this value or earlier. The field is null when no export yet covers any part of the requested range, and in that case `data` is empty.